`agent.message` is the event type that delivers the agent's text in a Claude Managed Agents session (beta). Its `content` holds blocks, so a Python client loops over `event.content`, checks whether `block.type` is `"text"`, and reads `block.text` from the blocks that match. In this example, `stream` is the session's open event stream.

```python
for event in stream:
    match event.type:
        case "agent.message":
            for block in event.content:
                if block.type == "text":
                    print(block.text)
```